**Q: I'm new to moving data from R to Python. How do I check that my CITE-seq protein matrix is usable for totalVI, and what should I be exporting from Seurat?**

totalVI, a scvi-tools model, needs raw integer counts for protein data. The scvi-tools troubleshooting guide in Anthropic's bio-research plugin checks the matrix stored in `adata.obsm["protein_expression"]` of your AnnData object. Raw counts should have a minimum of 0 and contain integers:

```python
import numpy as np
protein = adata.obsm["protein_expression"]
print(f"Min value: {protein.min()}")  # Should be 0 if raw counts
print(f"Contains integers: {np.allclose(protein, protein.astype(int))}")
```

On the Seurat side, export the counts slot, not the data slot. The guide's example pulls counts from the ADT assay:

```r
GetAssayData(seurat_obj, assay = "ADT", slot = "counts")
```